**Decision guide: `GET /query` or a Bulk API 2.0 query job in Salesforce**

The salesforce-api skill in Anthropic's claude-tag-plugins repository documents two ways to run SOQL, Salesforce's query language: `GET /query` with the query in the `q` parameter, and an asynchronous job created with `POST /jobs/query`. Its reference gives limits that help in choosing and shaping a request.

**How long is the query?** SOQL is capped at 100,000 characters. With `GET /query` a tighter bound applies, because URI plus headers must fit in 16,384 bytes and the encoded `q` value counts against that. Very long SOQL belongs in a Bulk API 2.0 query job, where it travels in the POST body:

```
POST /jobs/query
{operation:"query", query:"SELECT ..."}
```

**How will results be paged?** `OFFSET` cannot exceed 2000, and the reference says to avoid it for deep paging. A `GET /query` response can supply `nextRecordsUrl`, while bulk query results use the `Sforce-Locator` header as their continuation token.

**Does the query have a permitted shape?** `FIELDS(ALL)` and `FIELDS(CUSTOM)` queries allow a `LIMIT` of 200 at most. Parent traversal reaches 5 levels. Subquery nesting also reaches 5 levels, although it was 1 on older API versions.

**Is there budget left?** The `Sforce-Limit-Info` header, formatted `api-usage=<used>/<max>`, gives the rolling 24-hour call budget. `GET /limits` returns `{Max, Remaining}` for each limit, including `DailyApiRequests`, `DailyBulkV2QueryJobs` and `DailyBulkApiBatches`. The same response covers `DailyAsyncApexExecutions`, `DailyStreamingApiEvents`, `HourlyTimeBasedWorkflow`, `DataStorageMB`, `FileStorageMB`, `SingleEmail`, `MassEmail` and others.